`processing_status` is the field that signals completion in Claude's Message Batches API: the value `"ended"` means the batch is complete. A polling loop in Anthropic's TypeScript SDK retrieves the batch by ID and breaks on that value. Otherwise it can log `batch.request_counts.processing` and pause 60,000 milliseconds. Here `client` is the SDK client and `messageBatch` is the object returned by `client.messages.batches.create()`.

```typescript
let batch;
while (true) {
  batch = await client.messages.batches.retrieve(messageBatch.id);
  if (batch.processing_status === "ended") break;
  console.log(`processing: ${batch.request_counts.processing}`);
  await new Promise((resolve) => setTimeout(resolve, 60_000));
}
```